**Why a Claude response may contain no thinking block**

In the Claude API, a `thinking` block is the content block that represents Claude's reasoning before its answer. Some responses have none. There are four causes to examine, given here with the most likely first.

The first is that Claude had no need to think. Under adaptive thinking, Claude skips reasoning on requests that it can answer directly. If those requests called for more reasoning, the developer should raise effort. No effort level guarantees a block, however, so an application has to accept responses without one.

The second cause is the model's default. On some Claude models, thinking stays off until the request sets the `thinking` parameter. A request to such a model that leaves the parameter out gets no thinking block.

The third cause is a forced tool call. The `tool_choice` parameter can be set to `any` or to a named tool, and either value makes the response begin with the call itself. To leave room for thinking, the developer sets `tool_choice` to `auto` and explains in the prompt when the tool should be called.

The fourth cause involves tool loops, the run of requests in which Claude calls tools and the application returns results. If the thinking setting changes during that loop, the Claude API can drop thinking for the affected request. It reports no error when it does so. The thinking setting should therefore be changed between turns, after the loop has finished.